A scheduled task in Claude Cowork runs a skill automatically, for instance a custom `/headcount-recon` skill that reconciles headcount against the newest roster and payroll. There are two ways to create one: ask Claude to set up a scheduled task, or open Scheduled in the sidebar. When the task uses a folder on your computer, keep the computer on and awake with the Claude desktop app open so that Claude can access the folder.